**Which tools does tldraw give Claude? Exact names, please.**

The tldraw listing on the Claude marketplace names six tools:

- `diagram_drawing_read_me`
- `create_shapes`
- `update_shapes`
- `delete_shapes`
- `read_checkpoint`
- `save_checkpoint`

Three of the names refer to shapes (`create_shapes`, `update_shapes` and `delete_shapes`), two refer to checkpoints (`read_checkpoint` and `save_checkpoint`), and the remaining one is `diagram_drawing_read_me`. These six appear under the "Tools" heading of the tldraw page at claude.com/marketplace/plugins/tldraw, the listing whose tagline is "Let Claude sketch, draw, and diagram with you".